A release engineer has been asked to put a company's commerce assistant on Managed Agents. Before running anything, she wants to know which code the deployment step executes and what that code does.

Anthropic's anthropics/commerce-agents repository defines a shopping agent and a merchant agent that each run on the Messages API, the Claude Agent SDK and Managed Agents. For the Managed Agents path, the relevant module is `manifest.py` in the shared `commerce_common` package. Its job is to resolve a Managed Agents manifest.

The module is run by a shell script in the repository:

```
scripts/deploy_managed_agent.sh
```

She therefore has two files to review. The script is what runs the module, and `manifest.py` contains the resolution logic. If a manifest resolves to something unexpected during deployment, the Python module is where she should look.